**`amount` in `cost_report` results**

`amount` is the cost figure on each result that the `cost_report` endpoint of Anthropic's Usage & Cost Admin API returns, and it is not yet a dollar value. Divide it by 100 to get US dollars, so that an `amount` of 250 becomes $2.50. The Claude Cookbook's Python cost CSV export does this when it fills its `amount_usd` column, after making sure that the value is numeric.

```python
amount_usd = amount / 100
```